# Lab: growing a Claude Messages API call from three headers to five in Bash

In this lab you keep cURL flags in a Bash array and extend the array as the request's conditions change.

**Stage 1: the usual three.** Begin with the content type, the API key, and the required version header, whose value `2026-10-21` selects the API version.

```bash
headers=(
  -H "Content-Type: application/json"
  -H "x-api-key: $ANTHROPIC_API_KEY"
  -H "anthropic-version: 2026-10-21"
)
```

**Stage 2: a beta feature.** Refusal fallbacks let the API re-run a request that safety classifiers declined on Claude Fable 5.2, using a fallback model. The feature needs a beta header, which is one more line:

```bash
headers+=(-H "anthropic-beta: server-side-fallback-2026-07-01")
```

**Stage 3: an organization-wide key.** Suppose the key is scoped to the whole organization. The key itself remains in `x-api-key`. The workspace ID, a `wrkspc_...` value kept here in your own variable `WORKSPACE_ID`, travels in a header of its own:

```bash
headers+=(-H "anthropic-workspace-id: $WORKSPACE_ID")
```

**Stage 4: send it.**

```bash
curl https://api.anthropic.com/v1/messages "${headers[@]}" \
  -d '{
    "model": "claude-fable-5-2",
    "max_tokens": 16000,
    "fallbacks": [{"model": "claude-opus-4-8"}],
    "messages": [{"role": "user", "content": "Explain tides briefly"}]
  }'
```

**What to observe.** All five headers are now present, and all five are needed, because the request combines a beta feature with an organization-scoped key and is not an Admin API request.

**Limits.** Skip stage 3 for Admin API requests, since they refuse `anthropic-workspace-id`. The `fallbacks` parameter is rejected by the Batches API, is unavailable on Amazon Bedrock, Vertex AI and Microsoft Foundry, and is not listed for Claude Platform on AWS.